**How to list every member's effective spend limit with the Python SDK**

A Claude Enterprise admin who wants each member's cap and current spend calls `GET /v1/organizations/spend_limits/effective` in the Spend Limits API. The call needs an Enterprise Admin API key with the `read:spend_limits` scope. Claude Console organizations cannot use this API.

With the key in the `ANTHROPIC_API_KEY` environment variable, iterate over the list in Python:

```python
client = anthropic.Anthropic()

effective_limits = client.beta.organization.spend_limits.effective.list(limit=20)

for effective_limit in effective_limits:
    scope = effective_limit.scope
    if scope.type == "user":
        amount = effective_limit.amount or "unlimited"
        print(f"{scope.user_id}: {effective_limit.period_to_date_spend} of {amount}")
```

The loop keeps rows whose scope type is `user` and prints the user ID, the spend so far in the period, and the limit. A missing `amount` is printed as "unlimited" because `null` on an effective row means that no spend limit applies.

Underneath, the endpoint returns a `data` array holding one row per current member. Each row contains `scope`, `actor`, `amount`, `currency`, `period`, `source`, `spend_limit_id` and `period_to_date_spend`. The `actor` object has `type: "user_actor"`, `user_id`, `name`, `email_address` and `deleted`. The `source` object names the level that the limit came from, for example `{"type": "seat_tier", "seat_tier": "enterprise_standard"}`.

Results are paged by an opaque cursor. A response holds up to `limit` rows and a `next_page` value, which goes back unchanged as the `page` parameter until `next_page` is `null`. The SDK fetches these further pages as the loop advances, so `limit=20` is a page size and not a total.

Every request must carry the `anthropic-version` header. The SDK sends it for you, while a raw HTTP client has to add it.